By default, the Claude Messages API puts no cap on the number of web fetches within one turn. A developer who wants a ceiling, say five, sets the web fetch tool's `max_uses` parameter. Unsuccessful attempts use up the allowance as well, so with a value of 5, two failures leave room for three more fetches in that turn.

```json
{"type": "web_fetch_20250910", "name": "web_fetch", "max_uses": 5}
```